"Avoid redundancy" is one of the critical guidelines in canvas-design, a visual art skill in Anthropic's anthropics/skills repository. It applies to the design philosophy, the written aesthetic movement that Claude produces before the artwork. Under the guideline, each design aspect should be mentioned once. Points about color theory, spatial relationships or typographic principles should not be repeated unless the repetition adds new depth.